Sixteen tools, sorted here by prefix, come with a Claude plugin for observability data. Six start with `get_`: `get_alert_event_details_v1`, `get_logs_v1`, `get_traces_v1`, `get_schemas_v1`, `get_incident_details_v1` and `get_datetime`. Four start with `read_`: `read_dataprime_intro_docs_v1`, `read_metrics_guidelines_v1`, `read_rum_log_intro_docs_v1` and `read_rum_sdk_docs_v1`. Three start with `metrics__`: `metrics__list_v1`, `metrics__metric_details_v1` and `metrics__range_query_v1`. Two start with `manage_`: `manage_alerts` and `manage_parsing_rules`. The remaining one is `list_incidents_v1`. Together they form the full tool list of the Coralogix plugin in the Claude marketplace.